`path_prefixes` is an optional array in the body of the Claude API's beta Update Bundle Credential request. It gives the starts of the paths to which Claude Tag sends a Bundle credential, the secret a Bundle holds for an outside service. The array is the whole list and holds up to 8 entries of up to 128 bytes, each starting with `/`. Null or an empty list allows every path. An update that lets the credential match more requests than before must include the secret.

```json
{
  "path_prefixes": ["/api/v1/"]
}
```